**Handing the lookup result back**

Owen is writing a price checker for a hardware store. Claude requested his price tool, his code ran it, and the numbers sit in a Python list. He doesn't know where they belong in the conversation or under which role.

In an agent loop on the Claude API (code that calls Claude, runs the tools it requests and calls again), two messages are appended to `messages` before the next call. First comes Claude's own reply, as an `assistant` message containing `response.content`. Second comes the list of all `tool_result` blocks, as one `user` message. With the Anthropic Python SDK:

```python
messages.append({"role": "assistant", "content": response.content})
messages.append({"role": "user", "content": tool_results})
```

Each entry in `tool_results` has the form `{"type": "tool_result", "tool_use_id": block.id, "content": result}`. The loop then calls `client.messages.create` again so that Claude can answer.